**New here: do I need to set up fallback credit myself, and does it work in Managed Agents?**

*I've heard that retrying a refused Claude request on another model can be discounted, but I'm unsure whether I have to do anything.*

You handle it directly only if you write the retry code. Server-side fallback and client-side fallback apply the credit on your behalf. Fallback credit is in beta on select models via the Messages API, and Managed Agents doesn't offer it.

For a hand-written retry, send the `fallback-credit-2026-07-01` beta on both requests and copy the refusal's token onto the second. In Python, where `response` is the refused result for `messages`:

```python
retry = client.beta.messages.create(
    model="claude-opus-4-8",
    max_tokens=1024,
    cache_control={"type": "ephemeral"},
    messages=messages,
    fallback_credit_token=response.stop_details.fallback_credit_token,
    betas=["fallback-credit-2026-07-01"],
)
```